**Getting a 400 with `user_profile_not_found` when creating a Claude API external key. Why?**

`POST /v1/organizations/external_keys` returns HTTP 400 with that value in `error.details.error_code` when the request depends on a user profile that the organization can't use. A user profile represents one of your customers. Either the profile doesn't exist in your organization, or it is no longer active.

The dependency can be direct or indirect: the request may name the user profile by ID, or it may name a resource, such as an External Key, that is bound to that profile. Start by checking that the `user_profile_id` you sent belongs to the calling organization and is still active.